An agent that reconciles supplier invoices for a restaurant chain was moved to a lighter setting to save time. Now Claude Fable 5.2 sometimes processes part of the batch, lists what remains, and offers to continue.

Early stopping is tied to effort: Claude Fable 5.2 is more likely to end agentic work early at lower levels. For agentic work at `low` or `medium`, the system prompt should include text telling it to finish the whole task. Anthropic's suggested text begins this way:

```text
# Finishing work
Please avoid stopping while you still owe work the user asked for. Be persistent and do not stop unless needed.
```

The rest tells the model to work through ordinary obstacles such as timeouts, to leave deliberate blockers alone and report them, and to keep confirming risky or destructive actions. Add it in new conversations only, because resuming a stored conversation with a changed `system` value can return a 400 error.